A technical writer named Tomás is scripting a helper that documents small Python modules. His first draft spells out every step: open this file, search that folder, then write a new file. He wonders whether he has to plan each action himself.

With the Claude Agent SDK he does not. A call to `query`, the function that starts an agent, takes two inputs. The `prompt` says what he wants Claude to do. The `options` configure the agent, for example which tools are pre-approved. Claude works out which tools to use from the task in the prompt, so Tomás describes the goal and leaves out the sequence of tool calls.

In the TypeScript SDK the two inputs look like this:

```typescript
import { query } from "@anthropic-ai/claude-agent-sdk";

for await (const message of query({
  prompt: "Create a README.md documenting the functions in utils.py",
  options: {
    allowedTools: ["Read", "Glob"],
    permissionMode: "acceptEdits"
  }
})) {
  console.log(message);
}
```

In the Python SDK, `options` is a `ClaudeAgentOptions` object.